A developer who exposes a function for present conditions in a city has to pick a label for it before handing it to Claude through the Claude API. One word naming the subject does not say that the function fetches something, nor that the data concerns right now. A label with a verb and a qualifier says both. Anthropic's advice favors that specific style, so the tool's `name` should be `get_current_weather` in preference to plain `weather`.